**Q: We run an IPv6-only stack, and our MCP host publishes just `AAAA` records. Will that work as a claude.ai connector?**

No. Connectors on claude.ai are IPv4-only, so your MCP server's hostname needs an `A` record (the DNS record for an IPv4 address) in public DNS. A hostname that publishes only `AAAA` records, which carry IPv6 addresses, can't be reached. Claude resolves the hostname before making any request, and without a public `A` record it rejects the connection and shows "Couldn't reach the MCP server." Nothing will appear in your access logs, because no HTTP request is sent. Publish an `A` record for a publicly routable endpoint, and confirm that every address the hostname returns is globally routable.